**Which plans let Claude work in the Chrome browser?**

Having Claude interact with webpages in Chrome takes a paid subscription: Pro, Max, Ultra, Team, or Enterprise all qualify. The feature that provides this is Claude in Chrome, a browser extension. It isn't confined to the browser's side panel, since people working in Claude Cowork or in Claude Code can use it from those products as well.